`Test-Path` is the Windows PowerShell check for whether the Claude Code native installer put its program in place:

```powershell
Test-Path "$env:USERPROFILE\.local\bin\claude.exe"
```

A result of `True` means the native install is there, and the next thing to inspect is PATH, the list of directories that the shell searches for programs. A result of `False` means there is no native install. In that case, install Claude Code, unless it was already installed another way, such as with npm or WinGet, in which case check for conflicting installations.